**Q: If Claude is added to one of our Slack channels, can it pull from other channels? And what about DMs?**

Claude Tag, the feature that adds Claude to a channel in a team workspace like Slack, can be given access to information and data from other public channels. That access is something you choose to give it. DMs (direct messages) and private channels stay private. For example, if Claude is in your planning channel and useful background lives in a different public channel, you can give it access to that information. Claude Tag is available for Team and Enterprise accounts.